**Anthropic's outbound IP list is conditional**

Anthropic's outbound IP addresses (`160.79.104.0/21` and `153.61.208.0/20`) identify where Anthropic's requests to your systems originate. They call for action in one situation only: a firewall or IP allowlist on your side limits connections from Anthropic services, such as MCP connectors. Without that kind of restriction, there is nothing to add or reconfigure for these ranges.